"κ₄ = 3d − 1" was derived for Cantor sets built from 2 pieces. A proof that uses it for an m-piece set has gone wrong, because in that setting the true formula involves additive energy and may be off from the 2-piece version by a constant factor. The math-olympiad plugin in anthropics/claude-plugins-official gives this case in verifier_patterns.md to show what Pattern 23 catches; that pattern, named "Formula's scope never stated", targets identities taken beyond the special case in which they were proved.